Whether finance knows about a reserve, and where a matter appears in a filing, are details captured when a matter first enters the portfolio. A matter marked `reserved` carries its reserve amount and a note on finance notification, while one marked `disclosed` carries the filing and footnote where it appears. The other two options are `monitored` and `none`. All four are judged against house thresholds in the plugin's CLAUDE.md during the materiality step of `/matter-intake`, a skill of the litigation-legal plugin in anthropics/claude-for-legal.